**"Are there any bugs in this program?" as the safer wording**

The bug question is the recommended way to ask Claude Fable 5.1 to check code. It replaces compile-check phrasing, which makes a false positive from the model's safety classifiers more likely. A false positive blocks a harmless request and returns `stop_reason: "refusal"`. The change lowers the chance of a block without removing it entirely.

```text
Instead of: Does this program compile without errors?
Ask: Are there any bugs in this program?
```